The evaluation data behind the Claude Cookbook guide "Summarization with Claude" (August 7, 2024) is entirely notional. Its documents were either generated by Claude or taken from the SEC government website. The Promptfoo results recorded for Claude 3.5 Sonnet and Claude 3 Haiku were produced on this material, and the guide treats them as a beginning. It expects much better outcomes with real data, since the builder then knows more about the distinct problem set being summarized.